**What the four Keycloak configuration tests exercise**

When Keycloak serves as the authorization server for a self-hosted Claude Managed Agents deployment, it accepts workload authorization grants that the deployment signs and issues tokens for one MCP server. Four tests break the realm's configuration on purpose. In each, a test agent calls a tool, and the session's deployment log must show a specific refusal.

The first test concerns roles. Each scope of the MCP server has a realm role. Taking one role at a time, the administrator removes only that role from the test agent's user and has the agent call a tool that needs it. The log must contain `did not accept`.

The second concerns the **Audience** mappers, which hold the MCP server's URL. With that URL changed in the mapper of every scope, the log must again contain `did not accept`. This change also covers the test with another audience from the general tests for accepting grants.

Third is the **Custom audience mapping** on the **Advanced** tab of the deployment's client, which maps the identity provider to the realm's issuer URL. An altered value must lead to an `answer` of `invalid_grant`.

The last test targets the `jwt-claim-enforcer` executor, which requires the `platform` claim in place of a `typ` check. The administrator swaps the claim name for one that grants don't carry, for example `platform_test`, and the log must show an `answer` of `invalid_request`.

A refusal is only half of each result. Once the change is undone, the same call, made in a new session with a vault credential that has every scope, must succeed.